A physics teacher's students can plug numbers into a formula and plot a clean graph, yet several go blank when asked what a symbol stands for. He wonders whether that counts as building a model. By the standard in Anthropic's `k12-lesson-plan-creation` skill, it does not.

One of the skill's non-negotiables for grades 9–12 science is that mathematical models are explanatory, not decorative. In its words, an equation or graph that a student cannot connect to a physical mechanism "is not modeling — it is calculation."

The skill states what students must do instead. They explain what each variable represents, and they explain why the relationship takes the form it does. For his class, a correct numerical answer is therefore not enough until the student can tie the equation to what is physically happening.